Two small features are on the backlog of a spreadsheet-cleanup agent. One nudges Claude to wrap up when a run is getting long, and the nudge matters for a single turn only. The other lets the analyst type "skip the archive tab" while the agent is still calling tools. The draft design inserts both into the history and strips them out afterwards.

On Claude models with preserved thinking, removing or editing earlier content can make later thinking invalid, so the Claude API has a separate approach for each case.

The one-turn reminder is sent as a system message that clears itself, which requires a model that accepts system messages. The application then has no need to delete it.

The analyst's words are handled differently. Text that a user types during a tool loop is added to the user message.